The inbox-manager skill, part of Anthropic's Small Business plugin, ends its email digest by asking the owner whether to send all drafted replies or review them one at a time, and it tells Claude how to act on each answer. If the owner says "send all," Claude is to send every draft and report what went out. If the owner chooses review, Claude is to show one draft at a time, with the original email above the draft so the owner can see what is being answered.